On macOS and Linux machines with no network proxy configured, third-party (3P) deployments of Claude Desktop gained the ability to send Cowork task telemetry over gRPC on 2026-07-09. Those platform and proxy conditions were part of the v1.20186.0 release. The setting that selects this export protocol is `otlpProtocol: grpc`.